Already accepted, with ineligible customers still using covered Claude models in the same AWS account, Google Cloud project, or Azure subscription as eligible ones? Move their traffic immediately, except that a model with a later date from Anthropic can be moved by that date. Companies that haven't accepted yet should move it first. On Amazon Bedrock, Claude Models on Google Cloud (Google managed), and Microsoft Foundry, zero data retention (ZDR) can span the whole account, project, or subscription, and it can start at any point after acceptance of the Platform Zero Data Retention terms.